**Our staff answered a survey about how they use AI. Can Claude turn that into policy text?**

Yes, for part of a one-page nonprofit AI use policy, following the approach in Anthropic's Claude Academy tutorial for nonprofits. An Owner opens the organization's Claude account, pastes in the anonymous staff check-in answers, and asks for three things: short encouraged, ask-first and not-permitted lists in staff's own language; a suggestion of which connectors (links to systems such as Google Drive or Gmail) to approve first and which to hold; and a three-sentence "you said, we decided" paragraph showing staff how their input shaped the policy. An Owner may use the account for this before the policy is signed. Go over the draft with the policy's signer before any of it enters the policy.